Two IDs identify an existing host rule in Claude Tag, and they go in different places in Python. The one that starts with `apr_` names the domain entry and is passed first, by position. The one that starts with `capp_` names the Bundle and is passed by keyword as `bundle_id`. In the beta Claude Tag API (Claude Enterprise organizations only), this order holds for the SDK's `update`, which also accepts `match` for the changed fields, and for `delete`, which can leave Claude with wider access:

```python
client = anthropic.Anthropic()

entry_id = "apr_01Tk7mWb4XcQ9dF2yLs8Vn3e"
bundle_id = "capp_011CZkZjLP1cWxj5EtMmdgbq"

client.beta.organization.claude_tag.bundles.domains.update(
    entry_id,
    bundle_id=bundle_id,
    match={"methods": ["GET", "HEAD", "OPTIONS", "POST"]},
)
client.beta.organization.claude_tag.bundles.domains.delete(
    entry_id, bundle_id=bundle_id
)
```